**Q: What do "regulatory language", "testimonial issues" and "copyright concerns" mean in brand-review?**

These are three of the six legal and compliance flags that the `brand-review` skill in Anthropic's Marketing plugin tells Claude to check in every review. Regulatory language is content that may need compliance review, with financial services and healthcare given as examples. Testimonial issues are quotes or endorsements that appear without attribution or disclosure, such as a customer quote with no name attached. Copyright concerns arise when content appears to be closely paraphrased from other sources. All three apply whether or not a brand style guide has been configured.